Self-hosted Claude Managed Agents runs the whole Managed Agents service on the customer's own infrastructure. It is a different option from self-hosted execution, in which the sandboxes are what runs on infrastructure the customer controls. The distinction is scope: the entire service in the first case, the sandboxes in the second. Claude Managed Agents is Anthropic's beta harness for running Claude as an autonomous agent.